Every time the genealogy research agent does something annoying, its developer appends another rule. There are now separate lines for each kind of rambling and for each moment when it may or may not stop to ask the user.

Claude Fable 5 makes most of that list unnecessary. Its instruction following is strong enough that a brief instruction steers most behaviors, without each one being named. This holds for verbosity, where a short brevity instruction is as effective as listing each pattern. It also holds for checkpoints, the places where a long-running workflow pauses for a person. The stop-and-ask rules can collapse into one statement of principle:

```text
Pause for the user only when the work genuinely requires them: a destructive or irreversible action, a real scope change, or input that only they can provide.
```